Anthropic's aia-generation skill (ai-governance-legal plugin, claude-for-legal repository) reads `## Who's using this` in the plugin's CLAUDE.md practice profile. If the role is Non-lawyer, an uncertain date, deadline, phase-in, threshold or effective date is not stated inline with a `[verify]` or `[verify-pinpoint]` tag. Claude instead writes "effective date: confirm with counsel" or "threshold: confirm with counsel". The skill explains that a CISO unfamiliar with `[verify]` would read the tagged date as fact. Lawyer-role users get the inline `[verify]` treatment because they know what it means.